A math tutoring service has boxes of scanned worksheets and wants an agent to read them and reissue clean, typeset PDFs. The developer priced a separate text-recognition service and a LaTeX server before checking what the agent's machine offers.

A Claude Managed Agents (beta) cloud sandbox, an Anthropic-managed Linux container, has the whole chain pre-installed. The Poppler utilities `pdftotext` and `pdftoppm`, along with `qpdf`, handle PDF processing. `tesseract` performs optical character recognition, which turns images of text into text. TeX Live supplies `pdflatex`, `xelatex` and `latexmk` for typesetting.

The agent can try `pdftotext` on digital PDFs, use `pdftoppm` and `tesseract` on scanned pages, and typeset the result with `pdflatex`. The installed `tesseract` comes with English language data, which matters if some worksheets are in another language. Self-hosted sandboxes carry only what your worker provides.